The maker of a document-drafting tool has the Claude API pass declined requests to another model on the server. Most refusals disappear, but the logs show that one kind keeps reaching users, always with the same value in `stop_details.category`.

One likely cause is exclusion by category. Server-side fallback, the feature that retries a refused request on another model, does not cover every refusal category. Some categories are excluded, and it never retries them. A refusal in one of those comes back as a 200 response with `stop_reason` set to `refusal`, even though fallback is set up correctly.

The developer reads `stop_details.category` and looks the value up in the Claude Platform refusal categories reference, which states which categories server-side fallback never retries and what to do instead. A retry in the tool's own code is an option only if the category allows it.